**scan-plugins: non-blocking by default**

The scan-plugins GitHub Action from anthropics/claude-plugins-community, which runs a Claude-based policy scan of changed external marketplace plugins, is non-blocking by default. Its findings show up as `::warning` annotations and in a step-summary table, and the job carries on. One input changes this. With `fail-on-findings: true`, policy failures fail the job, and so do entries that could not be reviewed.

```yaml
with:
  anthropic-api-key: ${{ secrets.ANTHROPIC_API_KEY }}
  fail-on-findings: "true"
```